**We use Microsoft Entra. Will the Claude Compliance API show when our tenant is connected to or disconnected from the organization?**

Both actions have their own activity type in the feed at `GET /v1/compliance/activities`. Linking a Microsoft Entra tenant to the organization is recorded as `org_entra_tenant_linked` (object `OrgEntraTenantLinked`). Unlinking one is recorded as `org_entra_tenant_unlinked` (object `OrgEntraTenantUnlinked`). Each record carries `entra_tenant_id`, a string holding the directory (tenant) ID of the Entra tenant involved, so you can tell exactly which tenant was linked or unlinked.

```
GET /v1/compliance/activities?activity_types[]=org_entra_tenant_linked&activity_types[]=org_entra_tenant_unlinked
```

The `activity_types[]` filter cannot be combined with `exclude_activity_types[]` in the same request.